**Exact node label for `runc` sandboxes in self-hosted Claude Managed Agents? And what reads it?**

Put `cma.anthropic.com/sandbox-node=true` on every node that you reserve for sandboxes. The reader is the `runc` RuntimeClass, the Kubernetes object that chooses both the runtime and the nodes for sandbox pods. It matches the label through `scheduling.nodeSelector`:

```yaml
scheduling:
  nodeSelector:
    cma.anthropic.com/sandbox-node: "true"
```

That snippet is only part of the class, whose `scheduling` block also holds a toleration. The same nodes need a taint as well as the label, `cma.anthropic.com/sandbox-node=true:NoSchedule`, which keeps other pods off them. Run no other workloads on these nodes.